`reconnect_base_delay_ms` and `reconnect_max_attempts` govern mid-stream reconnection after network failures in the partner-built Zoom plugin's RTMS bot guide, part of Anthropic's knowledge-work-plugins repository. When a Real-Time Media Streams (RTMS) bot detects a WebSocket close, it retries with exponential backoff starting from the base delay, which defaults to 2 seconds, and it stops once the maximum number of attempts, 3 by default, is reached.

```javascript
reconnect_max_attempts: 3,           // Max reconnection attempts (default: 3)
reconnect_base_delay_ms: 2000,       // Initial delay: 2s (default: 2s)
// Exponential backoff: 2s, 4s, 8s...
```